**Q: Finance sent over our Claude API usage and cost reports. What's still missing before I can say what one processed invoice costs us?**

The number of invoices. Usage and cost reports supply the dollars at no charge, which makes them a free route to a baseline, but they don't tell you how many tasks were completed. A cost-per-task baseline is spend divided by completed tasks, and that denominator has to come from you or from your application's own logs.

Count the invoices your application finished and divide the reported spend by that count. If the same key also serves a different workload, such as an interactive assistant, work out a separate figure for each, since a blended one means nothing.